**A local tool that can't find its file**

A data analyst connected a small helper program to Claude Desktop and pointed it at `./sales.db`. After an update, the helper reported that the file was missing, although nothing had moved.

The helper is a local MCP (Model Context Protocol) server, and its starting folder had changed. Claude Desktop v18.19841.1 (2026-12-01) made the local MCP servers that the app starts, including an administrator's, and most desktop extensions start in a fixed folder:

- **Linux:** the home folder
- **macOS:** `/`
- **Windows:** `System32` for MSIX installs, otherwise Claude's program folder

On her Mac, the server started in `/`, so the relative path led to the wrong place. The fix is to use full paths for the files that a server's configuration names, for example `/Users/dana/data/sales.db` in place of `./sales.db`.